**`ActionContext` in the email agent demo's UI state proposal**

`ActionContext` is the TypeScript context type for actions in the Claude Agent SDK email agent demo. The undated UI state proposal keeps its seven existing members and adds one, `uiState`, for reading and writing persistent UI state. Among the existing members, `callAgent` takes `AgentOptions` and returns `Promise<StructuredOutput>`.

```typescript
interface ActionContext {
  emailAPI: EmailAPI;
  callAgent: (options: AgentOptions) => Promise<StructuredOutput>;
  notify: (message: string) => void;
  log: (message: string, data?: Record<string, unknown>) => void;
  sendEmail: (params: SendEmailParams) => Promise<void>;
  addUserMessage: (content: string) => void;
  addAssistantMessage: (content: string) => void;

  // NEW
  uiState: {
    get<T>(stateId: string): Promise<T | null>;
    set<T>(stateId: string, data: T): Promise<void>;
  };
}
```